After adding a second Docker host for its tide-and-berth MCP server, a marina operator sees a successful test call from Claude in the first host's log and is ready to sign off. The second host hasn't logged anything yet.

When a Claude Enterprise MCP tunnel runs on several clusters or hosts, the test covers every one. The developer reads the proxy log on each host and has an organization member repeat the tool call until each shows a new `request completed` line. On each host, in the deployment directory, within 2 minutes of a call:

```bash
docker compose logs --since 2m mcp-proxy | grep "request completed"
```

There is one exception: when the procedure being followed names the install to test, that install is the one to check. On a research preview tunnel, this applies only from release 3.0.0.